**How much instruction text can one Managed Agents agent carry, and where does it go?**

Claude Managed Agents offers two optional fields on `agents.create()` for this. The `system` string is the system prompt that defines how the agent behaves, and it can run up to 100K characters. The `skills` array supplies customized best-practices context with progressive disclosure, and it holds a maximum of 500 skills.

A code review agent, for example, could have its role and conduct described in `system`, while the team's review practices are attached through `skills`. The two limits use different units: characters for the system prompt, and number of entries for skills. An agent can be created with either field, both or neither.